When the draft step of the math-proof `siege` skill falls back to an earlier proved goal, the judge states that goal as the theorem of `proof.md` and writes its complete argument in full from the result files the ledger names for it. Where the named file is a `.partial.md` file, the text comes from the verify query files that carried it and whose answers certified it. The raised goal appears afterwards as an attempted statement with whatever was established toward it, and the Status section says which is which.